A translation agency runs an agent built with the TypeScript Agent SDK, and its project managers complain that long jobs sometimes stall without explanation. Tomasz, who maintains the tool, suspects usage limits and wants a banner that tells them so.

The message to handle is `SDKRateLimitEvent`, emitted when the session encounters a rate limit. Its `type` is `"rate_limit_event"`, and the details sit in `rate_limit_info`. The `status` field there is always present and is one of `"allowed"`, `"allowed_warning"`, or `"rejected"`. The numeric fields `resetsAt` and `utilization` are optional, so Tomasz's code has to cope with their absence.

```typescript
import { query } from "@anthropic-ai/claude-agent-sdk";

for await (const message of query({ prompt: "Review the glossary file" })) {
  if (message.type === "rate_limit_event") {
    const { status, resetsAt, utilization } = message.rate_limit_info;
    console.log(status, resetsAt ?? "no reset value", utilization ?? "no utilization value");
  }
}
```